Pausing an agent in self-hosted Claude Managed Agents stops all of that agent's sessions. It is the way to hold a session stopped across an upgrade from release 0.14.0, because sessions that were paused individually in 0.14.0 can run again on the new release. Pause the agent before you upgrade, and expect its other sessions to stop as well.